**Q: I tend to be optimistic about my own ideas. Does the Bio-Research plugin's risk skill have any ground rules for scoring assumptions fairly?**

It sets four critical rules for the scoring phase, and the first addresses your problem. The Risk Assessment and Assumption Analysis skill in Anthropic's Bio-Research plugin says to be brutally honest, which it defines as trying to convince yourself that you are wrong rather than right. The second rule is to distinguish biological assumptions from technical ones. The third is to consider whether the technical assumptions might improve over time. The fourth is to note which assumptions depend on earlier assumptions succeeding. These rules apply in Phase 3, where each assumption gets a 1-5 risk level and a time to test in months.